Enforcing policy on each tool call is one way to control what an agent is allowed to do, a question that Anthropic and Google Cloud raise for security and IT teams in their webinar "Claude on Google Cloud: Monitoring and Securing Agents at Scale". According to that session, developers get this per-call enforcement through the hooks and permission layers of Anthropic's Claude Agent SDK.